**Q: I'm building an allowlist in our gateway. Can you give me every Claude model that supports on-demand compaction on Google Cloud and on Anthropic-hosted Microsoft Foundry?**

A single list of 17 models covers Claude Models on Google Cloud (Anthropic managed), Claude Models on Google Cloud (Google managed) and Microsoft Foundry (hosted on Anthropic):

| Family | Versions |
| --- | --- |
| Claude Fable | 5.2, 5.1, 5 |
| Claude Mythos | 5.2, 5.1, 5 |
| Claude Opus | 5.6, 5.5, 5, 4.8, 4.7, 4.6 |
| Claude Sonnet | 5.6, 5.5, 5, 4.6 |
| Claude Haiku | 5.5 |

On-demand compaction, the application-triggered conversation summary, is in beta on the Messages API there and needs the `compact-2026-09-04` header. Keep Microsoft Foundry (hosted on Azure) on a separate allowlist, because it supports only seven models.